**Whoever can commit to the repo can instruct the agent**

An outside contributor who can write to a repository, package or archive can place text there that a Claude Managed Agents (beta) agent follows as instructions. Skills stored under `.claude/skills` in a mounted GitHub repository load without a review step. Cloud environments add another route, because `CLAUDE.md` and `AGENTS.md` can load when the agent opens a file. Restrict mounts to trusted repositories and count outsider-writable code as untrusted input. The built-in tool behind both routes is `read`.